**Limits on an Unstructured Transform request: 10 files, 50 MB each. Correct?**

Correct. Each request to Unstructured Transform, the document-processing plugin in the Claude marketplace, handles up to 10 files, and the size limit is 50 MB per file. The two numbers measure different things: the file count applies to a request, and the 50 MB figure applies to each individual file. A request with eight files of 20 MB each fits within both limits. A set of 25 files exceeds the count for a single request, and one 60 MB file exceeds the per-file size.